**Q: We run Java, C# and Rust services on Azure. Does each team need to hand-roll the token exchange with Anthropic?**

None of them do. With Workload Identity Federation, each service supplies its Microsoft Entra token through the Anthropic SDK's identity token option, and the SDK performs the `POST /v1/oauth/token` exchange and refreshes the access token. Where the option takes a token provider, the SDK calls that provider again on every refresh.

| Language | Option |
| --- | --- |
| Java | `IdentityTokenConfig` |
| C# | `IdentityTokenProvider` |
| Rust | `.identity_token()` |
| Python | `identity_token_provider` |
| TypeScript | `identityTokenProvider` |
| PHP | `identityProvider` |
| Go | `option.WithFederationTokenProvider()` |

Obtaining the Entra token, for example from the platform's managed identity endpoint, remains your code's job.